# Decision guide: error, empty result or fallback in a Ruby MCP tool

A Model Context Protocol (MCP) tool that declares an output schema must return structured content conforming to it, while error results are exempt from that validation. The example weather server for the Ruby MCP SDK handles missing National Weather Service data in three ways.

**Return an error when the tool could not get its answer.** Both tools use this helper:

```ruby
def error_response(text)
  MCP::Tool::Response.new([{ type: "text", text: text }], error: true)
end
```

`get_alerts` upcases the state code, requests `#{NWS_API_BASE}/alerts/active/area/#{state_code}` (the base is `https://api.weather.gov`), and reports "Unable to fetch alerts for #{state_code}." unless it receives a Hash containing `features`. `get_forecast` has three such exits:

- The points lookup produces no forecast URL: "Unable to fetch forecast data for this location."
- The detailed forecast cannot be fetched: "Unable to fetch detailed forecast."
- The list of periods, trimmed to the next five with `.first(5)`, is empty: "No forecast periods available."

**Return an empty list when nothing is a valid answer.** A state without alerts is a normal result. `get_alerts` sends an empty `alerts` array as structured content, with the text "No active alerts for #{state_code}." The two tools differ here, since zero forecast periods is treated as an error.

**Substitute a value when a single required field is missing.** An incomplete alert is still returned, with placeholders:

```ruby
properties = feature["properties"] || {}
{
  event: properties["event"] || "Unknown",
  area: properties["areaDesc"] || "Unknown",
  severity: properties["severity"] || "Unknown",
  description: properties["description"] || "No description available",
  instructions: properties["instruction"] || "No specific instructions provided"
}
```